# Decision Guide: Four Situations in the ai-governance-legal Setup Interview

The `cold-start-interview` skill of the AI Governance plugin (`ai-governance-legal`, in Anthropic's claude-for-legal repository) has Claude interview a legal team and record the results in a practice profile, the plugin config that its other skills read. It gives specific instructions for the following situations.

**The team has heard that an AI regime "should probably" matter to it.** The skill notes that companies often get told they "should probably care" about a regime, and it bars Claude from assuming that any particular one applies. Research comes first: Claude checks whether the regime reaches the company through jurisdictional nexus, threshold and system category before listing it as in scope.

**The team has never formally approved or rejected an AI use case.** Generic positions are not an acceptable basis for the use case registry, the record against which proposed uses are triaged. Claude is to say so in the config with this text: `[POSITIONS FROM INTERVIEW — these reflect stated preferences, not formally reviewed policy. Treat as starting points.]`

**The team has no documents at all.** The "I have nothing" path is still to be run. According to the skill, some of the best-run teams haven't yet written anything down, and the interview remains worthwhile. Claude must then mark in the practice profile which sections came from stated positions and which came from reviewed documents.

**The team is also setting up the privacy plugin.** The two interviews stay separate and run sequentially. Privacy impact assessments (PIAs), vendor assessments and policy frameworks do overlap, the skill acknowledges, but the orientation is different enough that running the interviews together loses sharpness.